**From what I can tell, you can read and update a Zoom Contact Center engagement, but the Engagements group has no delete call. Have I got that right?**

That matches the inventory. The Engagements tag of the Zoom Contact Center API has 8 operations, and none of them uses DELETE. For a single engagement, the path is `/contact_center/engagements/{engagementId}`: a GET there retrieves the engagement (`getEngagement`) and a PATCH updates it (`updateEngagement`). The remaining operations in the tag are one POST that starts an engagement and five more GETs. This count comes from the Contact Center reference in the partner-built Zoom plugin for Claude, which mirrors Zoom's official API Hub OpenAPI document.